A genealogy service runs an agent that extracts names from large batches of scanned parish registers. Researchers want to ask it follow-up questions while an extraction is underway, and they do not want one pending sign-off to freeze everything else.

Async tools in Claude Managed Agents, Anthropic's hosted agent service, fit this need. With async tools on, the agent keeps working and answers messages while its tool calls run. An approval holds only its own call, so a command waiting for a researcher's consent does not stop the remaining work.

Turning async tools on is the general recommendation when configuring an agent. The developer should still know the trade-offs: async tools can add cost, some cases call for leaving them off, and they can be switched off again if the genealogy service decides against them.